**Stopping Claude from handing work to certain helpers**

Rashid, a tech lead on a small payments dashboard, notices that Claude Code keeps passing code searches to a built-in helper and sometimes calls an unfinished one he wrote himself. He has been typing "do it yourself" at the start of each request.

These helpers are subagents, which Claude starts with the Agent tool. To stop Claude from starting specific ones, Rashid adds one rule per subagent to the `deny` array under `permissions` in his Claude Code settings. The format is `Agent(subagent-name)`, where the name matches the subagent's name field:

```json
{
  "permissions": {
    "deny": ["Agent(Explore)", "Agent(my-custom-agent)"]
  }
}
```

The rule works for both built-in and custom subagents. Here it covers Explore, the built-in agent for searching and analyzing codebases, and his own `my-custom-agent`.